**Three Zoom OAuth requests compared**

The OAuth flows guide in the partner-built Zoom plugin covers two flows whose requests look alike. The Device Authorization Flow serves devices without a browser and makes two kinds of request. The Client Authorization (Chatbot) flow serves Team Chat bots and makes one. All three are POSTs with the content type `application/x-www-form-urlencoded`, but they differ in URL, body and authentication.

| Request | URL | Body | Authorization header |
|---|---|---|---|
| Device code | `https://zoom.us/oauth/devicecode` | `client_id` | None in the plugin's example |
| Device token poll | `https://zoom.us/oauth/token` | `grant_type=urn:ietf:params:oauth:grant-type:device_code` and `device_code` | Basic |
| Chatbot token | `https://zoom.us/oauth/token` | `grant_type=client_credentials` | Basic |

The device code request is the odd one out. It identifies the app through `client_id` in the body, and the example code sends no Authorization header with it. Both token requests go to the same token URL and authenticate the same way, with `Authorization: Basic` followed by `CLIENT_ID:CLIENT_SECRET` encoded in base64. What tells them apart is the grant type, plus the `device_code` that only the device poll includes.

The outcomes differ as well. A chatbot backend gets back `access_token`, `expires_in`, `scope` and `token_type`, and presents the access token as a Bearer token on Chatbot API requests. That token lasts 1 hour and arrives without a refresh token, so the app uses its Client ID and Client Secret to request a new one after expiry. A successful device poll, by contrast, returns both an access token and a refresh token.